At an engineering consultancy, four People partners each write onboarding plans in their own style, and hiring managers complain that no two look alike. Luis, one of the four, has a version in Claude that everyone prefers.

Luis saved his request as a skill, a saved set of instructions for one task, named `/first-week-plan`. On Claude Team and Enterprise plans he can share it with his teammates, unless skill sharing is off for the organization. One step belongs to the recipients: each partner turns the skill on. From then on they can produce the plan the same way Luis does.

For a partner, that means the skill asks for the hire's name, role, location, and start date, builds from the onboarding template, manager's notes, and leave addendum, cites its files, and creates a doc.